**I've run workloads on Bedrock for a while but never looked closely at this: who processes the data when we call Claude there, and when does that matter?**

With Claude on Amazon Bedrock, AWS serves Claude, and so AWS stays the sole data processor. That is how Anthropic's webinar "Enterprise Transformation with Claude on AWS: Paths to Production" describes the arrangement. The webinar names three situations where having AWS as the only processor matters: regulated industries, strict data residency, and VPC-isolated workloads, meaning workloads kept inside a virtual private cloud. Claude on Amazon Bedrock is one of four ways to run Claude on AWS that the webinar presents.